**Claude Code in Claude for Government: availability**

Claude Code, the command-line tool that IT administrators install on agency devices, is in early access in Claude for Government. An agency that wants it requests access by contacting its Anthropic representative. Connecting the tool also takes setup work on the agency's side, including managed settings on each macOS, Windows, or Linux device.